**Onboarding prompts for the Kahoot! plugin**

The Kahoot! plugin's listing in the Claude marketplace suggests five onboarding prompts, which are sample requests a user can start with. In them, a kahoot is the multiple-choice activity that the plugin's AI generates. The prompts are:

- "Turn my study notes into a kahoot I can practice with"
- "Make a 10-question game from this article"
- "Create a quick knowledge check for my team"
- "Build an onboarding kahoot for new employees"
- "Create an icebreaker game for a team meeting"